Five Vaadin development tasks each have a skill of their own in one Claude marketplace plugin. Aura theme CSS is handled by `aura-theme`, tests without a browser by `vaadin-browserless-testing`, and form structure by `vaadin-form-layout`. Polished interface design falls to `vaadin-frontend-design`, and finding workarounds for existing Vaadin APIs falls to `vaadin-usage-review`. These five make up the skill list of the Vaadin Skills plugin.